Trust in a certificate authority (CA) on a Claude Enterprise MCP tunnel outlives the token that added it. If an organization revokes a setup token after discovering it was used to add a CA, that CA is still trusted by Anthropic afterward. Ending that trust takes a second, separate step aimed at the certificate authority rather than the token, and an Owner (Owner or Primary Owner) has to perform it by revoking the CA.